**After I send a PDF to the Claude Messages API, where do I find the answer, and how can I tell how many tokens the document cost me?**

Claude's analysis comes back as text blocks in the response's `content` array. Token consumption is in `usage`, split into `input_tokens` and `output_tokens`. This sample response is for a PDF sent by URL to `claude-opus-5-6`:

```json
{
  "id": "msg_01Hfp8YuFjQ55VgWbpdHDehB",
  "type": "message",
  "role": "assistant",
  "model": "claude-opus-5-6",
  "content": [
    {
      "type": "text",
      "text": "This document is an addendum to the Claude 3 model card, reporting updated evaluation results. The key findings include..."
    }
  ],
  "stop_reason": "end_turn",
  "usage": {
    "input_tokens": 45000,
    "output_tokens": 300
  }
}
```

In this example the request, PDF included, used 45,000 input tokens, and the reply used 300 output tokens. With the Python SDK, `print(message.content)` displays the blocks, where `message` is the value returned by `client.messages.create`.